**Large tasks whose steps depend on one another**

Some big jobs break down into parts that can't run at the same time, because a later part builds on an earlier one. Revising an article is such a case, since the draft has to be written before Claude can rewrite it. Subtasks like these are described as non-parallelizable. For developers building with the Claude API, the pattern that fits them is the chaining workflow, which runs the smaller steps one after another.